Claude Fable 5.2, Claude Fable 5.1 and Claude Fable 5, along with Claude Mythos 5.2, Claude Mythos 5.1 and Claude Mythos 5, have interleaved thinking (reasoning between tool calls) available through the Messages API on Claude Models on Google Cloud (Google managed) and on Microsoft Foundry (hosted on Anthropic). Microsoft Foundry (hosted on Azure) is different, since its list for the feature includes neither a Claude Fable model nor a Claude Mythos model.